**Who can see that advice was truncated**

The executor model gets a notice in its context when the advisor model's guidance hits the cap, since the API adds the notice to the end of the advice. Client code reads the same notice when the result is the plaintext `advisor_result` variant. For a cap of 2048 the appended text is `[Advisor output truncated at max_tokens=2048.]`, and the number follows whatever cap you chose. This truncation marker belongs to the advisor tool (`advisor_20260301`, Claude Messages API beta) and depends on `max_tokens` being present in the tool definition.